An HR director is about to announce that her company will try AI agents, and employees have already asked whether their jobs are at risk. She looks for what the vendor itself says about its customers' experience.

If the vendor is Lindy, the AI agent platform powered by Claude, the relevant statement comes from Everett Butler, Head of Marketing at Lindy. In Anthropic's case study he said customers consistently tell Lindy that it doesn't replace team members but makes existing teams more effective. He said sales reps close more deals, support agents solve harder problems and executives make better decisions when not bogged down by repetitive work. On the model, Butler said: "Claude has been pivotal in making our AI agents feel more human, more helpful, and more trustworthy." These are the claims of Lindy's marketing head, and she should present them as such.